Prompt frame bodies in Inference hooks (Claude Enterprise only) are JSON objects with nine fields: `type`, `request_id`, `tenant_id`, `actor`, `source`, `messages`, `session_id`, `model`, and `metadata`. Anthropic sends one to your AI security server before inference starts on a governed request. The `messages` array holds the conversation transcript up to the current model call. The `model` field gives the public model identifier when available, such as `"claude-sonnet-4-5"`, and is typed string or null.